The Claude API `system` parameter is the wrong home for varying values. Lines such as "current date: X", "mode: Y" or "user name: Z" sit at the front of the cached prefix, and any change to them invalidates everything downstream. Such context goes later, in `messages`:

```json
{"role": "system", "content": "Current mode: editing."}
```

That form, a mid-conversation system message, depends on model and platform and is not available on Claude Sonnet 5. Where it is unsupported, the same information is sent as text in a user message.